Message threads are the Claude API feature that removes repeated uploads from a conversation. The first call sends the conversation as usual, and every later call sends only its new messages. Prompt caching does a different job: it saves the model from re-reading the prefix, the opening stretch of the prompt that stays the same. With caching alone, each call still uploads the full conversation, and the API handles all of it again before the model begins. A thread caches nothing itself, and the model still reads the whole conversation, so a thread is measured on top of caching and not in place of it.